A travel-itinerary service catches every failure from Claude as a generic `Exception` and then searches the message text for words like "rate" or "not found". The matching is brittle, and the Java team cannot reliably tell a throttled request from a missing resource.

The Anthropic Java SDK has typed exceptions, meaning distinct classes for kinds of error, so code can branch on the class and leave the text alone. They are in the package `com.anthropic.errors`. Among them are `AnthropicServiceException`, `RateLimitException` and `NotFoundException`, and the package contains others as well.

```java
import com.anthropic.errors.AnthropicServiceException;
import com.anthropic.errors.RateLimitException;
import com.anthropic.errors.NotFoundException;
```

With those imports, the itinerary service can write one `catch` clause for `RateLimitException` and another for `NotFoundException`. The error classes are not among the request and response types in `com.anthropic.models.messages`; they have this separate package.